**Q:** Our plan is a Messages API script that walks through several thousand source files and applies the same multi-step migration to each. A colleague says Anthropic has something else for this kind of work. What is it, and what's the catch?

**A:** Your colleague means Claude Managed Agents. For a large job on Claude Platform that repeats one step across many items, like your source files, it is another way to build what you would otherwise script on the Messages API.

Weigh two trade-offs before you switch. First, the files have to reach the service: you either upload them or mount a GitHub repository. Second, Managed Agents is in beta. Confirm as well that your platform offers it, because not every platform does. The Messages API script remains a valid way to finish the job.